**Checking which Slack workspaces are set up for Claude Tag**

An organization can retrieve the Slack workspaces it owns that are set up for Claude Tag, sorted by `created_at` with the latest first. To check just one, it sends the workspace's Slack identifier as `slack_workspace_id`, and an empty `data` means that workspace is not set up. For a workspace belonging to a connected Slack Enterprise Grid, the answer is 404 until setup has happened. Anthropic's beta Organization API names this endpoint List Slack Workspaces:

```
GET /v1/organizations/claude_tag/slack_workspaces
```